Lucía spent the morning renaming variables with Claude Code and now faces a tricky concurrency bug. She keeps adding "think harder" to her messages and cannot tell how much reasoning is actually configured.

The `/effort` command sets the effort level, which governs how much reasoning the model applies. It accepts levels from `low` to `xhigh`, plus `max` and `auto`, and `status` prints the current level:

```
/effort status
/effort max
```

She sends each line as its own message. The `max` level is session-only, so it does not carry into tomorrow's session. For her scripted runs, `/effort` also works in non-interactive mode (`-p`) on Claude Code v2.1.205 or later. The full syntax is `/effort [level|auto|status|ultracode [on|off]]`.